Server-side tools on the Claude API have an iteration limit, and hitting it suspends the turn. Resuming differs from answering an ordinary tool call: the manual Python loop records only `{"role": "assistant", "content": response.content}` and then re-sends, leaving out any user message of `tool_result` entries. The loop recognizes this situation by the stop reason `pause_turn`.

```python
response = stream.get_final_message()

if response.stop_reason == "pause_turn":
    messages.append({"role": "assistant", "content": response.content})
    # send `messages` again; no tool_result message is added
```